Browser-based applications should reach the Claude API through their own back end instead of from code running in users' browsers. The reason is exposure: a credential placed in a webpage's code is readable by every person who uses that page. In the typical layout, the web front end sends its request to the back end, and the back end keeps the credential and makes the Claude API call.